`SDKAuth` authenticates the Zoom Meeting SDK for Linux in the "Transcription Bot (Linux)" guide of the partner-built Zoom plugin for Claude. The code places the JWT token in the `jwt_token` field of an `AuthContext`, creates an `IAuthService` with `CreateAuthService`, and registers a delegate with `SetEvent` before making the call. `MyAuthDelegate` is the guide's class derived from `IAuthServiceEvent`.

```cpp
AuthContext auth_ctx;
auth_ctx.jwt_token = jwt_token_from_step1;

IAuthService* auth_service;
CreateAuthService(&auth_service);
auth_service->SetEvent(new MyAuthDelegate());
auth_service->SDKAuth(auth_ctx);
```